**Code review: a Python forecast of Claude Team API credits**

Claude Team plans include monthly credits for the Claude API. A developer submitted this Python helper to forecast the included balance for the coming billing month:

```python
def forecast(standard_seats, premium_seats, unused_last_month):
    return standard_seats * 20 + premium_seats * 100 + unused_last_month
```

The per-seat rates are right: $20 USD for a Standard seat and $100 USD for a Premium seat, pooled into one balance. The review asked for three changes.

1. **Remove `unused_last_month`.** Whatever is unspent expires when the billing cycle ends, and nothing rolls over. New credits arrive shortly after the plan payment is processed. On annual plans, both arrival and expiry are monthly.
2. **Apply the ceiling.** The pooled Team credit never exceeds $500 USD a month.
3. **Name the inputs precisely.** The seats that count are those on the plan at the start of the billing month, and this holds for the first credit too.

```python
def team_credit(standard_at_start, premium_at_start):
    return min(standard_at_start * 20 + premium_at_start * 100, 500)

assert team_credit(3, 2) == 260
assert team_credit(3, 3) == 360
```

The assertions describe a team with three Standard and two Premium seats, which receives $260 USD. After it adds a third Premium seat, the following month's credit is $360 USD.

The reviewer also asked for a comment on scope. The function fits Team plans, including the discounted Nonprofit and Scientists plans, which use the same rates. Max is a flat $100 USD a month and Ultra a flat $200 USD, while Free, Pro, and Enterprise plans aren't eligible for these credits.